# Questions developers ask before adopting Claude's browser use tool

**Can a Claude Managed Agents agent use it?**
No. The browser use tool, declared as `browser_toolset_20260801`, is not available in Claude Managed Agents. You reach it through the Messages API on select models, and your application executes each call in its own browser.

**Does it work with Claude Haiku 5.5 or Claude Opus 4.8 on the Claude API?**
Yes, with both. The Claude API supports it on Claude Haiku 5.5; Sonnet 5, 5.5 and 5.6; Opus 4.8, 5, 5.5 and 5.6; Fable 5, 5.1 and 5.2; and Mythos 5, 5.1 and 5.2.

**Which other platforms offer that same set of models?**
Claude Models on Google Cloud does, in both its Anthropic managed and Google managed forms. So does Microsoft Foundry (hosted on Anthropic).

**Do I have to write the tool-call loop myself?**
Not if you use the browser toolset class in the Python or TypeScript SDK, which is in beta. The SDK runs the loop along with whatever checks you configure. The driver, meaning the code that controls the browser, can come from a partner or can be one you write in either language.

**Is there a driver I can study?**
Anthropic publishes one on GitHub at `anthropics/claude-quickstarts`, in the `browser-toolset` directory. It is a minimal Python and TypeScript driver for the SDK's browser toolset, and it controls Chromium by means of the Chrome DevTools Protocol.

**Can I deploy that example as it stands?**
It is not production code. Read it to see how a driver for the SDK's browser toolset is put together.